**Q: If I give someone view-only access in Claude Docs, can they get around it by asking Claude to make the edits? I assumed Claude has full rights to any doc it wrote.**

They can't, because Claude doesn't hold rights of its own over the doc. In Claude Docs, Claude always acts with the permissions of the person who asked, and it can't do anything that person doesn't have permission to do. Someone with only view access can't have Claude edit the doc for them.

Claude also doesn't start work by itself. It works on a doc only when a signed-in person asks it to, and that person's access sets the limit on what Claude can do.